**JIT or SCIM provisioning on Chat and Chat + Claude Code Enterprise plans**

JIT or SCIM provisioning, the two provisioning methods for adding users to a Claude organization, assigns a seat automatically on legacy Claude Enterprise plans that have Chat and Chat + Claude Code seat types. Each newly added user receives the highest-available seat type, which is Chat + Claude Code if one is available. A Chat seat covers Claude on web, desktop, and mobile apps, and Chat + Claude Code adds Claude Code access. Admins and above can manually reassign seat types afterward in Organization settings > Members.